**Shortening is harmless, lengthening means a rewrite**

A developer who wants to adjust how long a running conversation stays cached should know which way is cheap. Shortening lost nothing in Anthropic's Messages API trials of October 21, 2026: all 12 five-minute requests on conversations cached for an hour hit the full cache and added only the latest turn. Lengthening triggered a complete rewrite at the 1-hour price all 55 times, on the first 1-hour request carrying a new turn. The setting involved is the prompt cache duration, tested on Claude Haiku 5.5, Claude Sonnet 5.5, Claude Opus 5.5 and Claude Fable 5.1.